The Claude API's memory tool (`memory_20250818`) provides cross-session persistence: whatever the agent chose to save in `/memories` comes back later with lossless fidelity. It has two limits. It offers no help with in-session context growth, so the current session's context window can still become very large. It also adds tool-call overhead, because every read from memory and every write to memory is a tool call. The lossless guarantee covers only what was actually saved.